A question about how one particular SDK in the Model Context Protocol (MCP) project is governed does not belong to the Governance Working Group, despite that group's name. The Governance Working Group takes part only in coordinating the line that separates project-wide matters from per-SDK ones. Its partner in that coordination, and the owner of per-SDK governance, is the SDK Working Group.